**Why a bucket won't attach on its own**

An attempt to add a bucket or key to a Claude Platform workspace can fail because of a setting that the request left alone: Anthropic Human Review. As long as it remains on, the attachment is refused. Platforms that offer Enterprise Frontier Safeguards (EFS) to customers fix this by combining the two changes. Attaching the bucket and switching Human Review off go into a single request, with both storage fields set, made through the Admin API.